An administrator in Claude for Government can confine what Claude's file tools read during Code sessions in Claude Desktop to the session's project folder plus the folders listed under **Allowed workspace folders**. The restriction needs Claude Desktop 1.46388.1 or later, since older versions ignore it, and it is not active until turned on. Shell commands are a separate matter: how they are affected depends on the operating system. This option is **Block reads outside workspace folders** on the **Config** page.